**Q: Surely the priciest model, Claude Fable 5.2, knows about the most recent events?**

Price and recency don't line up here. Claude Fable 5.2 and Claude Haiku 5.5 have cutoffs of June 2026, while Claude Opus 5.6 and Claude Sonnet 5.6 have cutoffs of October 2026.

Anthropic gives two dates per model. The reliable knowledge cutoff is the date through which the model's knowledge is most extensive and reliable. The training data cutoff describes the broader range of data used in training. For each of these four models the two dates fall in the same month: June 2026 for Fable 5.2 and Haiku 5.5, and October 2026 for Opus 5.6 and Sonnet 5.6. A topic from September 2026 falls inside the cutoffs of the latter pair only.